Ticket purchases in a planetarium's chat kiosk crash whenever the seat count arrives as `"four"` instead of `4`. The team expects to swap Claude models over time and wants a fix that survives the swap.

Strict tool use fits. Adding `strict: true` to a tool definition makes Claude's tool inputs follow the tool's JSON Schema, and type-safe parameters are guaranteed when the stop reason is `tool_use`. Every Claude model supports it through the Messages API (`/v1/messages`). In the Python SDK, the definition goes in the `tools` list of `client.messages.create`:

```python
{
    "name": "buy_seats",
    "strict": True,
    "input_schema": {
        "type": "object",
        "properties": {"seats": {"type": "integer"}},
        "required": ["seats"],
        "additionalProperties": False,
    },
}
```

The feature is also eligible for HIPAA readiness, on the condition that protected health information (PHI) stays out of JSON schema definitions.